# How to set up computer use in Claude Desktop on a Mac

Computer use lets Claude Code, the Code tab of the Claude Desktop app, open apps and control your screen. It needs macOS 14 or later and a Pro, Max, or Ultra plan. On Team and Enterprise plans it is in public beta and requires v18.33141.0 or later plus an Owner's activation. It acts on your real desktop, with access to whatever you approve.

1. Download or update Claude Desktop at claude.com/download, then restart the app.
2. Open **Settings > Capabilities**. Under **Computer use**, switch on **Enable computer use** if it is off. A Windows user is finished at this point; a Mac user continues.
3. Grant two system permissions, because the toggle has no effect on macOS without them. **Accessibility** lets Claude click, type, and scroll, and **Screen Recording** lets it see the screen. Click **Open System Settings** beside each missing permission and allow it.
4. On macOS 27.3 or later, allow Accessibility through **System Settings > Privacy & Security > System & App Protection Override**. Remove Claude if it is listed, click **+**, add Claude, and click **Override System Protections**. That choice lets the Claude app control your whole Mac. Picking **Choose Apps** leaves Claude unable to click or type reliably.
5. Ask Claude for a task in a desktop app. The first time it needs that app, a prompt in the session shows the level of control and offers **Allow for this session** or **Deny**. Terminals, Finder, System Settings, and other apps with broad reach add an extra warning.

When computer use isn't running in the background, your other windows disappear while Claude works, so that it touches only the approved app. They come back afterward unless you turned off **Unhide apps when Claude finishes**.